**Checking an agent's `grep` and `read` settings from Terraform**

To find out whether a Claude Managed Agents agent has its `grep` or `read` tool enabled, and which permission policy governs that tool's execution, a Terraform user reads two attributes per tool. One is `enabled`, a Boolean, and the other is `permission_policy`. Neither can be set on the data source, because both are read-only. In the Anthropic Terraform provider, which is in public beta, the `anthropic_beta_agent` data source exposes the pair under these paths:

```
tools.agent_toolset_20260401.configs.grep
tools.agent_toolset_20260401.configs.read
```